Seven hours of pairing produced what would normally take 1-2 weeks of work, by Dexter Horthy's account, and it won over an initially skeptical partner, Vaibhav from the YC W23 company BoundaryML. The all-day session came after months of refining Claude Code workflows internally and sharing them with close founder friends. Horthy called it the moment that told him HumanLayer needed to go all in on the approach.